Before rolling out a search tool, Nkechi, who leads customer success at a software firm, needs to know whether it reaches customer accounts and support cases or only messages and files.

Anthropic's Enterprise Search plugin can search seven kinds of source, and they may be connected in any combination:

- **Chat:** messages, threads, channels, DMs
- **Email:** emails, attachments, conversations
- **Cloud storage:** docs, sheets, slides, PDFs
- **Wiki or knowledge base:** internal documentation, runbooks
- **Project management:** tasks, issues, epics, milestones
- **CRM:** accounts, contacts, opportunities
- **Ticketing:** support tickets, customer issues

For Nkechi, the CRM and ticketing categories cover the account records and support cases that she asked about. Because any mix is allowed, she could connect those two together with email and leave the others for later. The plugin's README notes that answers become more complete as more sources are connected.